**Owner step and member step for Slack search in claude.ai**

Giving an organization's members Slack search in claude.ai takes one organization-level action followed by one action per person. The organization-level action belongs to an Owner, happens a single time, and is done at claude.ai/admin-settings/connectors, the **Organization settings > Connectors** page. The per-person action is each member linking their own account. Together these stages set up the Slack connector, which requires a Team or Enterprise plan and a workspace where the Claude app in Slack is already installed.